To put the Claude app and the Claude Code coding agent under a single subscription, Anthropic gave its business customers an upgrade path on August 20, 2025. Organizations on the Team plan or the Enterprise plan could move to a seat that adds more usage along with Claude Code. Anthropic calls these premium seats.